**Two-step MCP configuration in Claude Managed Agents**

MCP configuration in Claude Managed Agents (beta) happens in two steps. Agent creation declares the Model Context Protocol (MCP) servers that the agent connects to, by name and URL, with no authentication tokens. Session creation then supplies authentication by referencing a preregistered vault, which is a collection of credentials registered once and referenced by ID. The split keeps secrets out of reusable agent definitions and lets every session authenticate with its own credentials.